**The Retool plugin for Claude: an overview**

Retool appears as a plugin in the Claude marketplace, at claude.com/marketplace/plugins/retool. The listing carries the tagline "Build production apps and manage Retool with AI agents," which names two kinds of work: building apps and managing Retool itself.

The management side is spelled out in the listing's description. According to it, the plugin connects Claude directly to a user's Retool workspace, and that user can then manage users, configure resources and run admin operations directly from Claude Chat or Code.

The listing names 23 tools for the plugin. Every name begins with the prefix `retool_`, followed by a verb and the object that the verb applies to, as in `retool_list_apps`. Taken together, the tools cover eight areas of a Retool workspace: resources, apps, workflows, users, user invites, folders, environments and the organization.

The app-building half of the tagline corresponds most closely to the three tools whose names refer to apps:

- `retool_generate_react_app`
- `retool_list_apps`
- `retool_get_app`

Two of these follow the list-and-get pattern that recurs across the plugin, with a plural name for listing and a singular name for getting. The third, `retool_generate_react_app`, is the only one of the 23 tools that uses the verb "generate" and the only one whose name mentions React. The remaining 20 tools belong to the other seven areas.